A regional sales director notices that the four territory figures on a quarterly summary don't seem to add up to the national number, and she doubts the growth rates too.

The validate-data skill in Anthropic's Data Analyst plugin has a step for verifying calculations and aggregations. Where possible, it tells Claude to spot-check five things: recalculate a few key numbers independently, verify that subtotals sum to totals, check that percentages sum to 100% (or close to it) where that is expected, confirm that YoY/MoM (year-over-year and month-over-month) comparisons use the correct base periods, and validate that filters are applied consistently across all metrics.

The subtotal check addresses her territory figures, and the base-period check addresses the growth rates. These are spot-checks done where possible. She passes the summary to `/validate-data`, and the report marks each checked metric as verified or as having a discrepancy.